**My code creates a Managed Agents session and then makes a second call to send the first prompt. Is the second call necessary?**

It isn't. Claude Managed Agents (beta) lets you seed a session at creation with `initial_events`, an optional array in the CreateSession body. Put a `user.message` event in it, with the prompt as a text block:

```json
{
  "agent": "agent_abc123",
  "environment_id": "env_abc123",
  "initial_events": [
    {
      "type": "user.message",
      "content": [{ "type": "text", "text": "Review the auth module." }]
    }
  ]
}
```

That single request creates the session, delivers the message and starts the agent loop. The array holds up to 50 events, and the accepted types are `user.message` and `user.define_outcome`.